**What happens when the research tool comes up nearly empty while the clinic memo is being built? Does it quietly fall back on the web?**

The instructions forbid that. The memo skill in Anthropic's claude-for-legal legal-clinic plugin has a rule called "No silent supplement." When a query to a configured research tool returns few or no results for a rule the memo needs, the skill tells Claude to say so and stop. Claude is not to fill the gap from web search or from model knowledge without asking first. Whether to accept lower-confidence sources is a decision for the supervising attorney.